**Q: I read that Cainex has Claude Code revise its medical coding agent's instructions based on auditor corrections. I assume that loop worked well from the first version?**

A: No. Cainex co-founder and CTO Uriah Israel said in "The Claude Code guide for startups" (August 20, 2026) that "It didn't start this clean." The first version of the self-improvement loop overfitted: "It would 'fix' things by encoding the specific case, and we were accumulating patches instead of getting smarter." Cainex, whose agents read medical records and generate codes that direct hospital billing, then changed the approach in two ways. It forced changes to express general principles, and it capped how many specifics can enter a change at all. Israel's stated rule for the loop is "fix the principle, not the example."